`permission_error` with HTTP status 403, when it mentions `sts:GetWebIdentityToken` or `sts:TagGetWebIdentityToken`, points to missing AWS STS permissions on Claude Platform on AWS. The error message also identifies an IAM principal. Grant that principal both STS actions, even when the message mentions only one of them. The pair is part of the IAM permission needed to call the API.